Chunks of 640 bytes are the size to use when nothing is heard from custom audio sent into a Zoom meeting on Windows. If the virtual microphone stays silent, the pieces of audio handed to the Zoom Meeting SDK have the wrong size. That cause and fix are stated in the send-raw-data guide of the Zoom plugin, kept in anthropics/knowledge-work-plugins.